An inventory assistant for a warehouse checks stock through several internal services. Its developer adds up the time Claude spent starting and writing its responses, and the sum falls well short of what floor staff wait.

The missing seconds belong to the last term of the approximate equation for a Claude API task:

**task time = calls × time to first token + output tokens ÷ output speed + everything else**

"Everything else" is what happens outside the model: tool execution, the network, queues, a compaction, a rate-limit retry and the application's own processing.

He can estimate the term by subtracting the two model terms from the wall-clock time of the whole task, then checking each item on that list. If the stock lookups or retries account for most of it, less time outside the model is the way to shorten the task, and that work goes first.